**Q: Claude API webhooks: is "session status idled" just another name for "session idled"? What status types exist?**

They are two separately defined types. The Claude API's beta webhooks have `BetaWebhookSessionIdledEventData` and, apart from it, a group of four session status event data types whose names all contain `SessionStatus`:

- `BetaWebhookSessionStatusIdledEventData`
- `BetaWebhookSessionStatusRescheduledEventData`
- `BetaWebhookSessionStatusRunStartedEventData`
- `BetaWebhookSessionStatusTerminatedEventData`

The status group therefore covers idled, rescheduled, run started and terminated. Likewise, `BetaWebhookSessionStatusRunStartedEventData` is a different type from `BetaWebhookSessionRunningEventData`. When you list the beta webhook types that your code handles, give each of the four status types its own entry.